**My app has a toggle that enabled orchestration mode an hour ago. Must users still ask for a workflow each time, and when does that permission lapse?**

They don't need to ask. In Anthropic's orchestration mode example for the Claude API, the description of `Workflow` (the tool that runs subtasks as parallel agents) accepts either of two permissions: the user explicitly requests a workflow, or a system message confirms that orchestration mode is on. The second kind is standing, so it covers later turns too. It lasts until another system message says the mode is off, and from then on the opt-in rule governs again. These notices are mid-conversation system messages, so check that your model and platform support them.